Before his outdoor gear shop adds anything new to Claude, Tomás, who looks after the shop's software, likes to write down what comes with it and what address it talks to. A colleague has asked to work with their Redo store from Claude, so he needs that inventory.

The Redo plugin on the Claude marketplace lists three items under "What's included." The first is a connector named Redo, which connects to mcp.getredo.com. The other two are skills, each with a description of when it is used. One is redo-analytics, for merchants asking for numbers about their store, such as return rates or refunds. The other is redo-process-return, for actions such as accepting, rejecting or refunding a return.

Tomás's note therefore records one connection, to mcp.getredo.com, and two skills: redo-analytics and redo-process-return.